A `[PROVISIONAL]` tag on the reviewer note and on each finding block of a vendor AI review signals that generic assumptions were used: US jurisdiction, a lawyer role, a middle risk appetite and no playbook. With no configured positions to match, the review raises common vendor-AI risks from first principles, and it closes with a recommendation to run `/ai-governance-legal:cold-start-interview` for output calibrated to the practice. This is the provisional mode of vendor-ai-review, a skill in the ai-governance-legal plugin of Anthropic's claude-for-legal repository.